Two things break at once at a grocery delivery company: driver tracking fails and the order page slows down. The site reliability engineer leading the response needs to know how bad each problem is, how they compare, and who should be pulled in.

The Rootly plugin for Claude includes a skill named incident-response, which investigates outages and active incidents with Rootly context. It is meant for requests such as investigating a failure, assessing impact, comparing simultaneous incidents, or choosing mitigation or responders. Each of his questions falls within that list. He can ask Claude to assess the impact of the tracking failure, compare it with the slow order page as a simultaneous incident, and help choose a mitigation and the responders for each one.